`BetaToolParam` is the type that carries `EagerInputStreaming` for a tool used by the beta streaming tool runner in the Claude API Go SDK. The tool is still passed to the runner in `tools`. In addition, a `BetaToolParam` goes into `params.Tools` with `EagerInputStreaming` and the tool's `Name()`, `Description()` and `InputSchema()`. The runner doesn't validate input against the schema, so the tool's handler must check the input itself.

```go
// params.Tools also holds a BetaToolParam with EagerInputStreaming set
runner := client.Beta.Messages.NewToolRunnerStreaming(tools, anthropic.BetaToolRunnerParams{BetaMessageNewParams: params, MaxIterations: 5})
```